`/publish-post` is a command in the Windsor.ai for Local Business plugin for Claude. It drafts one post and publishes it to Instagram, Facebook Pages, LinkedIn Pages, Threads, TikTok, YouTube or Google Business Profile. It can also cross-post to several of these destinations. Publishing comes after the user approves every version of the post.